Suppose an administrator turns Live sharing off, or a member removes a connector (MCP server) they had shared on a Claude artifact. The share can then stop working, temporarily or permanently, while the Compliance API feed shows no revocation. The same holds if the member's account is removed, if the sharer loses direct access to the artifact or leaves it unopened for a long time, or if the artifact is deleted, for which `claude_published_artifact_deleted` is the activity to check. A missing `claude_artifact_connector_share_revoked` activity therefore does not prove that a share still works.